**Tailoring wins and losses to a specific buyer in Claude Cowork**

When a competitor comparison is headed for one kind of buyer, its wins and losses should center on that person's priorities. Claude Cowork reframes the comparison this way once the prompt says who the buyer is. Writing "for a mid-market ops lead" points the draft at an operations lead's concerns, while "for an enterprise security buyer" points it at a security buyer's. The practice is simply to name the audience in the prompt.